Global and regional endpoints are the two endpoint types for Claude on Amazon Bedrock (`bedrock-runtime`). Global endpoints route dynamically for maximum availability, while regional endpoints guarantee that data is routed through specific geographic regions. The prefix on the model ID makes the selection. `global` means the global endpoint; every other prefix is regional and named for its geography, for example `au` for Australia and `jp` for Japan. The types on offer vary by model.